Twenty small remarks about naming and tidiness landed on Jamal's last pull request, and he nearly scrolled past the one comment that mattered. His teammates have started skimming reviews for the same reason.

Those small remarks are 🟡 Nit comments from Code Review, the Claude Code feature that reviews pull requests. Jamal can limit how many a single review posts by adding a cap to `REVIEW.md`, the repository's file of review-only instructions:

```markdown
## Cap the nits

Report at most five Nits per review.
```

A cap like this keeps reviews actionable, and it is written as a plain sentence because the file is freeform Markdown. He puts it in the `REVIEW.md` at the repository root, merges it and protects the default branch, since some `REVIEW.md` instructions need the root file on a protected default branch.